To give the most capable Claude models to teams with the hardest work while everyone else begins on Sonnet, an admin uses two settings. The one that decides which models a team may access is an entitlement. The one that picks the model for the start of a new conversation is a default. These are the two levels of what Claude Enterprise calls model controls.